# Families of error codes in the Claude API's Token Count endpoint

The Token Count endpoint of the Claude API, `POST /v1/messages/count_tokens`, returns the number of tokens in a Message without creating it. When it rejects a call with one of its own codes, the code is the value of `error.details.error_code`, and each code has a fixed HTTP status. Sorting the codes by the subject in their names makes the statuses easier to learn. Three such families follow.

## Tools

The tool family is uniform. `tool_name_conflict`, `tool_reference_unresolved` and `available_tools_limit_exceeded` are all returned with status 400. The last one does not begin with `tool_`, so a prefix match would miss it.

## Compaction

Seven codes begin with `compaction_`. Two of them refer to blocks, `compaction_block_ambiguous` and `compaction_block_misplaced`, and two end in a mismatch, `compaction_content_mismatch` and `compaction_tool_changes_mismatch`. These four carry status 400, and so do `compaction_nothing_to_summarize` and `compaction_signature_invalid`. The remaining code, `compaction_unavailable`, breaks the pattern with status 529.

## Organization and key

Status 400 also accompanies `organization_on_hold`, `organization_url_fetch_disabled` and `claude_code_key_creator_not_member`. The fourth member, `organization_media_urls_disabled`, comes with status 403. Two of these names end in `_disabled` and are easy to confuse: the `url_fetch` code is a 400, while the `media_urls` code is a 403.

A client that receives a 529 or 403 from `count_tokens` can check for `compaction_unavailable` or `organization_media_urls_disabled` respectively, since each is the only endpoint-specific code with that status.